"Upgrade the Claude integration" is all the ticket says, and the new hire at a ticketing company for small concert venues reads it as switching to a newer model. Her lead meant the client library: the Anthropic Python SDK, from 0.x to 1.x.

These are separate jobs with separate guides. An SDK major-version upgrade guide concerns the SDK package itself, taken from one major version to the next. Per-model migration guides, listed on platform.claude.com, concern moving to a target Claude model.

For the package upgrade, the authoritative list of changes is the guide kept in the SDK's own GitHub repository. In Python's case that is:

```
https://github.com/anthropics/anthropic-sdk-python/blob/main/MIGRATION.md
```

It holds every breaking change with before/after code, the new minimum Python version and the upgrade command. She rewrites the ticket as "SDK package, 0.x -> 1.x" and builds her checklist from that guide.